**How to move a user to a custom seat tier in Claude for Government**

This procedure is for an organization owner working in the organization admin portal of Claude for Government. It applies when a member needs different model access or a different spend limit. The thing to change is the seat tier, since the tier determines which models a member can use and how much. The member's role is a separate setting that determines what they can manage.

1. Open **Tiers** and review the Anthropic-managed seat tiers. If one of them already fits the need, continue with step 3.
2. If none fits, create your own tier on the same page. A tier that you create carries custom model access and spend limits.
3. Check **Seats**. This page reports how many seats of each tier your organization has and how many are currently in use.
4. Go to **Users** and find the person. Their usage can be checked here, which helps confirm that the change is warranted.
5. Change the person's seat tier on **Users**. Roles are changed on this page too, so make sure that you are editing the tier and not the role.

There is no waiting period after step 5. A seat tier change applies to the user's very next request, as does an updated spend limit or a reset of the user's rate limits. Most changes in the portal take effect immediately in this way, so make the change only when the user is ready for it. The timing for settings on the **Config** page to reach users' Claude applications is documented separately and should not be inferred from this rule.